**Which parts of an eval run can reach the network**

Any host is reachable by a Claude Code plugin's own hooks and real MCP servers during testing. Granting `WebFetch(domain:…)` opens a direct path to that domain. Only granted shell commands are held to the sandbox's network rules. Keep these three cases apart when reasoning about a run of `claude plugin eval` (v2.1.269 and later), since its network sandboxing stops at shell commands.